Teachers at a language school rely on a Zoom chat bot every day, and Gustav, the administrator who wrote it, wants to try some changes. Last time he experimented, the bot stopped working for everyone in the middle of the afternoon.

The partner-built Zoom plugin, published in Anthropic's knowledge-work-plugins repository, covers this in the local testing advice of its Team Chat / Chatbot deployment guide: "Keep a "dev" app and "prod" app to avoid breaking production while iterating." Here "dev" is the app for development and "prod" is the production app that people actually use.

Gustav therefore keeps two apps. The teachers stay on the prod app, and his experiments happen on the dev app, where a mistake does not reach them. The same guide suggests a tunneling tool that exposes his local development host over HTTPS when he needs to test webhooks.